In code review at a library catalog vendor, someone spots that the new checker for Anthropic's access records accepts every signing key the server hands over. Keys served for the Access Transparency transparency log (beta, Compliance API) are untrusted until you match them yourself.

After fetching the verifier key set, compute each fingerprint locally as the SHA-256 of the base64-decoded `public_key`. In Python:

```python
import base64, hashlib

def fingerprint(public_key: str) -> bytes:
    return hashlib.sha256(base64.b64decode(public_key)).digest()
```

Keep a key only when both conditions hold: your verifier supports its algorithm, and its fingerprint appears in Anthropic's Published key fingerprints table. Store each key's dates from that table too, because they determine which keys must have signed a checkpoint (the log's signed commitment to its entries) on a given date.